# Decision guide: restricting model choice in Claude Code

Claude Code has an allowlist setting, `availableModels`, that limits which models people can name. Two other settings tighten it, and they answer different needs.

**Do you want to remove one model while keeping the rest of its family?**
Use `deniedModels`, a managed-settings key that needs Claude Code v2.1.283 or later. It overrides the allowlist for the models it names, and it also works when no allowlist is set. Users no longer see the blocked model in the `/model` picker, an attempt to select it is rejected, and the Default option skips it. This `managed-settings.json` allows Opus and Sonnet models except Opus 5.5:

```json
{
  "availableModels": ["opus", "sonnet"],
  "deniedModels": ["claude-opus-5-5"]
}
```

**Do you want the Default option to stay inside your allowlist?**
Use `enforceAvailableModels`, available from Claude Code v2.1.175. Under prefix matching, the standard way that allowlist entries match model IDs, the **Default** entry in `/model` can resolve to a model that the list doesn't include. The key is a Boolean that defaults to `false`, and `true` extends a non-empty allowlist to **Default**:

```json
{
  "availableModels": ["sonnet", "haiku"],
  "enforceAvailableModels": true
}
```

With these settings, people can name only Sonnet and Haiku models, and **Default** becomes the first of those that is available.

**Is `availableModels` unset or empty?**
Then `enforceAvailableModels` has no effect. Of the two keys, only `deniedModels` works in that situation.